**Q: Our shared request builder serves apps on Claude Sonnet 4.6 and Claude Sonnet 4. Same cleanup for both when targeting Claude Sonnet 5.6?**

No. Both remove sampling parameters such as `temperature`, which return errors on Claude Sonnet 5.6. That step is listed for Claude Sonnet 4.6, Claude Sonnet 4.5, Claude Sonnet 4, and Claude Haiku 4.5.

Your Claude Sonnet 4 app has three further steps, which it shares with Claude Sonnet 4.5 and Claude Haiku 4.5 but not with Claude Sonnet 4.6:

* Replace assistant prefills, which return errors on Claude Sonnet 5.6.
* Remove beta headers that the model doesn't need, such as `context-1m-2025-08-07` and `interleaved-thinking-2025-05-14`.
* Check how you parse tool input.

These steps are for Messages API code.